**Where the schedule of a timed email listener is kept**

A job such as a daily summary runs by the clock, and in the email-agent demo (anthropics/claude-agent-sdk-demos, TypeScript) its timing is not written in the listener file. The cron expression lives elsewhere, with a config file or database as suggested places, paired with the ID of the listener it drives:

```typescript
{ listenerId: "daily_summary", cron: "0 9 * * *" }
```

A cron scheduler must be in place to use these `{ listenerId, cron }` mappings. This arrangement applies to Claude Agent SDK demo listeners whose event is `scheduled_time`.